**Q: I'm new in-house and we've never had a standard diligence request list or a written issues memo. Am I stuck with nothing after setting up the corporate-legal plugin for M&A?**

You aren't. The cold-start-interview skill, which sets up the corporate-legal plugin from Anthropic's claude-for-legal repository, covers this case. When an M&A user uploads neither a request list nor a prior issues memo, the skill tells Claude to make an offer at the end of the M&A module: "Want me to draft a starter diligence request list and issues-memo skeleton in your format?"

The drafts are based on what you told the interview about materiality and category structure. You can edit them and reuse them on the next deal.